**Listing only the memory stores you created on Bedrock**

A caller that wants to see just its own memory stores on Amazon Bedrock has to ask for that explicitly, because the creator filter is off (false) unless set. The switch is a boolean in the query string, and passing true drops every store that the caller did not create. On the beta Claude API endpoint List Memory Stores (Amazon Bedrock), this optional parameter is `created_by_me`.

```
GET /anthropic/v1/memory_stores?created_by_me=true
```